How your organization pays for the Claude API decides whether publishing involves waiting on a reviewer. If Anthropic sends your organization invoices for its API usage, a Linked billing app (a Claude Platform OAuth feature in beta) doesn't go through Anthropic's review when you publish it. This payment arrangement is called invoiced billing.